Arjun's support chatbot acts as a Model Context Protocol (MCP) client. Its callback handler accepts any authorization result that arrives, and he has realized it cannot tell whether a result belongs to a sign-in the chatbot actually started.

The OAuth state parameter fits this gap. The client sends a state value when it begins the authorization code flow and later compares what comes back with that original value. The MCP authorization specification, version 2026-07-28, lists this among its protections against open redirection. MCP clients SHOULD use and verify state parameters in the authorization code flow, and SHOULD discard results in two cases: when the state is not included, and when it does not match the original.

The rule is a SHOULD, a recommendation and not a MUST. Arjun follows it, storing the state and dropping any callback with a missing or mismatched value.